# API spans and SDK spans in Claude's OpenTelemetry support

API spans and SDK spans are the two sources of OpenTelemetry spans for Claude. API spans are emitted by the Claude API, and SDK spans are emitted by the Anthropic SDK. OpenTelemetry support has stable status on each of these platforms:

- Claude API
- Amazon Bedrock, including Amazon Bedrock (bedrock-runtime)
- Claude Platform on AWS
- Claude Models on Google Cloud, both the Anthropic managed and the Google managed offering
- Microsoft Foundry